To keep things tidy, Kwame, a documentary editor, placed a link named `footage` inside his project folder, pointing to a directory elsewhere on his disk. A Cowork task on his computer already used the project folder. When he gave Claude the path through `footage` to connect it, Claude refused.

Claude Desktop v5.11492.0 (2026-11-12) changed how a folder is connected by its path to a Cowork task that runs on the user's computer. Claude refuses a path that goes through a link inside a folder such a task uses, if the link leads outside that folder. Kwame's path meets every condition: the link sits in a folder a task uses, and it points beyond that folder.

He should choose the footage folder where it really is on the disk, not the link to it.